SDK toolsets are a suggested starting point for Claude's browser use tool, which lets Claude operate a browser that your application runs. Anthropic's Python and TypeScript SDKs each have a browser toolset class, and that class is in beta even though the browser use tool is stable. A partner's integration is the other suggested way in. You can also skip both and handle the tool calls in your own code.